The manifest URL parameter is one way to set an OpenTelemetry collector by hand in a direct-provider deployment of Claude for M365 (Excel, PowerPoint, Word, and Outlook add-ins on Amazon Bedrock, Google Cloud Vertex AI, Microsoft Foundry, or a gateway). Append the keys to the taskpane URL in the custom manifest, and put `otlp_headers` after `#` so the credential stays out of server request logs:

```text
https://pivot.claude.ai/?otlp_endpoint=https://otel-collector.example.com#otlp_headers=Authorization=Bearer%20<token>
```